The Cloudinary Asset Management MCP Server, listed in the Claude marketplace, includes a group of tools for working with individual assets, meaning images, videos and files in Cloudinary. These tools are `upload-asset`, `asset-rename`, `asset-update`, `get-asset-details`, `delete-asset` and `delete-derived-assets`. The naming order varies: `asset-rename` and `asset-update` put the noun first, while the other four begin with the verb.